An architect at a software company has several models available and must decide which one gets the jobs where mistakes are expensive. He looks for a company that has explained its own choice.

Atlassian explained its reasoning in Anthropic's case study. It put Claude behind the workloads where the cost of a wrong answer is highest. For Atlassian's reasoning tiers, Claude stood out on three counts: consistent instruction-following, strong long-context handling and dependable tool orchestration. Sherif Mansour, Atlassian's Head of AI, said the company prioritizes reliability in enterprise workflows, and added: "The Claude models are better at following complex instructions consistently and handling larger amounts of context without losing important details, especially where quality and trust matter a lot." The architect notes that this is Mansour's assessment, based on Atlassian's workloads.